In Inference hooks, a feature available only to Claude Enterprise organizations, the `webhook-id` request header serves as an idempotency key. Anthropic sets a unique value for each delivery to your AI security server, the HTTPS service that returns allow or deny verdicts. When a connection attempt fails and Anthropic retries, the retry carries the same value as the first attempt. A server should therefore deduplicate on this header, treating a repeated value as the same delivery.